**Hi, fairly new to this. Our company is on the claude.ai Team plan, and I was hoping to pull usage reports with the Usage and Cost API. Can we?**

Not through the Team plan organization. The Usage and Cost API is a legacy API whose endpoints are part of the Admin API, and the Admin API isn't available to organizations on the claude.ai Team plan. Check whether your company also has a Claude Console organization. If it does, you can use the Admin API with that Console organization, including the Usage and Cost API, by authenticating with Admin API credentials such as a Console Admin API key.